**Dictation in Claude Code for VS Code fails with "Dictation error: Couldn’t connect to the speech service". How can I tell whether our proxy is to blame?**

The log will show it. A proxy that inspects TLS traffic can produce `Dictation error: Couldn’t connect to the speech service` in the Claude Code VS Code extension, and earlier versions word it as `Dictation error: WebSocket error:`. Open the Command Palette, run **Claude Code: Show Logs**, and find the most recent `WebSocket error` line. A certificate error on that line, for example `unable to get local issuer certificate`, confirms the cause. Dictation can keep failing until Claude Code trusts the proxy's certificate, which you arrange through `NODE_EXTRA_CA_CERTS` on extension version 2.1.307 or later.